**Access Transparency events while the Compliance API is off**

*Our organization is enrolled in Access Transparency. I know that ordinary Activity Feed recording stops when Anthropic's Compliance API is disabled. Do Access Transparency events stop as well?*

They don't. For an enrolled organization, Access Transparency events continue to be recorded while the Compliance API is off. You just can't read them during that time. After the API is turned back on, the Activity Feed, which is the Compliance API's feed of activity events, returns them.

This makes them different from regular Activity Feed events, where activity from the off period is never recorded and can't be recovered. Separately, a Claude Console organization with Enterprise Frontier Safeguards can't turn off the Compliance API itself, since Access Transparency and Safety Cases need it.